**Avoiding missed late uploads during diligence**

A downloaded zip of a data room leaves out whatever gets uploaded afterward. Reviewing the live, indexed document set avoids that gap, because late additions are there when Claude reads the room. In Claude Cowork, this direct reading comes from connecting Box or Datasite. Each tool that Claude is to work with needs a connector of its own, and permissions and access remain under the user's control.